**If a control's `attestation` is null in the Compliance API security posture response, that means no one has signed off on it, right?**

That is one possibility among several, so null does not prove that nobody has attested. In the response of `GET /v1/compliance/organizations/{organization_id}/security_posture`, a control's `attestation` is null in these situations:

- Nobody has attested to the control.
- Attestations of that kind are not enabled for the organization.
- The control's `status` is currently `descriptive`, `not_applicable` or `not_evaluated`.
- The attestation stored for the control is of a kind that this endpoint does not return.

In the last case an attestation exists, but the API response doesn't include it. A report built on this endpoint should not label every null as "never attested".